Fleet-wide migrations, meaning code changes applied across many repositories, could be carried out at Spotify faster than had previously been possible once its Claude Agent SDK background coding agent was in place. The engineer who made that claim in Anthropic's case study called it "a promising sign of how AI can reduce the complexity of maintaining large code bases and a clear signal of how AI is reshaping development velocity." He is Max Charas, a Senior Staff Engineer at Spotify.